Latecomers to a language school's online conversation groups keep complaining that the people who were already on camera don't show up on their screens. Kenji, who maintains the site, wants to know why. The Zoom plugin's video-sdk/web skill describes this behavior of the Zoom Video SDK for Web: when a user joins a session that is already in progress, the videos of existing participants do not render automatically.

The app has to handle those participants itself. Kenji's code must manually iterate over `getAllUser()` and call `attachVideo()`, the method that returns a VideoPlayer element to append to the DOM. Since the stream object is only available once `join()` completes, that work belongs after the join. The skill points to `examples/video-rendering.md` for the patterns.